Mobile devices and Chromium-based browsers other than Google Chrome are unsupported for Claude's browser extension, so setup has to begin in Google Chrome itself. From there the steps are to visit the Chrome Web Store, press "Add to Chrome," and enter your Claude account credentials at the prompt. The puzzle piece icon leads to a thumbtack beside "Claude," which pins the extension. After you grant the necessary permissions, the Claude icon in the toolbar opens the side panel of Claude in Chrome, which requires a paid plan.